A reschedule move on the morning dashboard of Anthropic's Claude for Manufacturing plugin is only ever a draft: one traced move accompanies each significant exception and is never applied, while all exceptions state their commitment impact. The count of data problems includes only classes 1 to 5 and 8, set out in a numbered table with two or three example rows for each finding. Outside that count and below the table, Class 6 records take one line each under the heading "Checked, nothing wrong". The morning-plant-pulse skill follows these rules on its Today panel.